A landscaping company's developer uploaded the firm's planting-plan rules and is now defining the agent that should follow them. He copied an example that says `"skill_id": "xlsx"` and wonders whether to type a friendly name such as "planting-rules" there.

In Claude Managed Agents, a name like `"xlsx"` identifies an Anthropic skill. His upload is a custom skill, so `type` is `"custom"` and `skill_id` is the skill ID from the Skills API, such as `"skill_abc123"`. Skills attach to the agent definition through `agents.create()`, shown here in the Python SDK:

```python
agent = client.beta.agents.create(
    name="Planting Agent",
    model="claude-opus-5-6",
    system="You draft planting plans.",
    skills=[
        {"type": "custom", "skill_id": "skill_abc123", "version": "latest"},
    ]
)
```

The `version` field is optional and defaults to `"latest"`, for custom and Anthropic skills alike. To use one particular revision of the rules, he sets it to a specific version number.